**Is stdout logging banned for every MCP server?**

*Q: I've been told MCP servers can never write to stdout. Mine is served over HTTP and I'd like to keep logging to standard output as I do in my other services. Do I have to redo it?*

A: No, you can keep it. The ban covers STDIO-based Model Context Protocol (MCP) servers, where writing to stdout corrupts the JSON-RPC messages and breaks the server. An HTTP-based MCP server can log to standard output safely, because that output doesn't interfere with the HTTP responses. What decides it is the transport. If you later run a server over STDIO, stdout logging has to go: in Ruby that means no `puts` or `print`, and a logger that writes to stderr or files in their place.